**The `#<ref>` suffix on a Claude Code marketplace source**

Appending `#<ref>` to the source in `/plugin marketplace add` pins a Claude Code plugin marketplace to a particular branch or tag, where `<ref>` is that branch or tag name. The suffix applies to marketplaces hosted on GitHub and to those added by git URL. This command pins the ref `stable`:

```text
/plugin marketplace add your-org/your-marketplace#stable
```